**The refusal-fallback middleware and the `fallback-credit-2026-06-01` header**

The Anthropic SDK refusal-fallback middleware (`BetaRefusalFallbackMiddleware` in Python) attaches the `fallback-credit-2026-06-01` beta header to every request on its own. As a result, a client-side fallback from Claude Fable 5 to Claude Opus 4.8 after a classifier block gets cache-read billing on the cached prefix in place of a cache write. The developer does not have to read or pass fallback credit tokens.